To obtain a rate-limited version of a function that creates Zoom meetings, the partner-built Zoom plugin for Claude wraps that function with a limiter, as its meeting-automation guide in anthropics/knowledge-work-plugins demonstrates. The original function is `createMeeting`, and the throttled result is assigned to `createMeetingLimited`. A limiter built with the JavaScript library `bottleneck` does the wrapping, in one line, through its method `limiter.wrap`.

```javascript
const Bottleneck = require('bottleneck');

const limiter = new Bottleneck({ minTime: 100, maxConcurrent: 5 });

const createMeetingLimited = limiter.wrap(createMeeting);
```